**I have a `file_id` from a Claude code execution result. How do I save the actual file to disk with the right name?**

Use the Files API, which is how files generated by the Claude API code execution tool are downloaded. In the Python SDK, `retrieve_metadata` gives you the filename, `download` fetches the content, and `write_to_file` saves it:

```python
client = Anthropic()

file_metadata = client.files.retrieve_metadata(file_id)
file_content = client.files.download(file_id)
file_content.write_to_file(file_metadata.filename)
print(f"Downloaded: {file_metadata.filename}")
```

Here `file_id` is an ID taken from the code execution tool result, where it appears after Claude saves a file to its output directory. If a request to a model such as `claude-opus-5-6` produced several files, repeat these calls for each ID.